**What is `cma-egress`, and do I need it?**

`cma-egress` is the egress gateway for self-hosted Claude Managed Agents. It's a proxy, shipped in the release archive, that sits between your sandboxes and the internet. A default install leaves it off.

You need it if you want environment variable credentials, which let an agent's commands call a service while the sandbox holds only a placeholder for the secret. The gateway is the component that inserts the real value into outgoing requests, and your server accepts those credentials only while it is on. Hosted guides say these credentials aren't supported with self-hosted sandboxes, but that statement is about the hosted service, not your own server.